**Q: Coming from years of Excel. Where are freeze, merge, and currency formatting in Claude Sheets?**

Most of it sits in right-click menus. In Claude Sheets (beta), right-click a row number or column letter to freeze, group, move, or resize it. For merging, select the cells, right-click, and choose "Merge cells." To display numbers as currency, percentages, dates, and more, use "Number format" in the toolbar.

Headers may already be handled for you. When Claude Sheets recognizes a block of cells with a header row as a table, it gives that block a table look and keeps the header in view as you scroll.